Moving a personal Claude account to a Team or Enterprise organization brings much of a person's work directly into the organization's workspace, with no data export needed. Not everything moves. The move is possible only when the personal account and the organization use the same email address for that person.